**Briefing: what Guru claims and what it provides in the Claude marketplace**

*Product.* Guru appears in the Claude marketplace (claude.com/marketplace/plugins/guru) as an integration that lets Claude search a company's knowledge and interact with it. It can be added to Claude from that page.

*Mechanism.* The integration is Guru's MCP Server, which connects Anthropic's Claude to what Guru describes as a company's trusted knowledge layer.

*Guru's claim on grounding.* Guru says the connection grounds every AI answer in "verified, permission-aware information—not outdated docs or hallucinations." The contrast Guru draws is between checked company knowledge that follows access permissions on one side, and stale documents or invented answers on the other.

*Guru's claim on trust.* The listing also says verification and lineage are built into the server. Guru argues that these features make trustworthy answers easy for Claude to deliver in every workflow.

*Tools.* Six tools come with the server. In the order the listing gives them, they are `answer_generation`, `create_draft`, `search_documents`, `update_card`, `list_knowledge_agents` and `get_card_by_id`.

*Attribution.* The statements about grounding and trust are Guru's own description of its server.